**How to get the Claude in Chrome extension installed, signed in and connected**

Claude in Chrome is a Chrome extension that you can use from the Chrome side panel, from Claude Cowork and from Claude Code. These steps cover two kinds of setup failure: the extension refuses to install or sign in, or it doesn't connect to Claude Desktop or Claude Code.

**When installation or sign-in fails**

1. Verify your subscription. Claude in Chrome needs an active paid plan: Pro, Max, Ultra, Team or Enterprise.
2. On Team or Enterprise, ask your admin whether the extension is enabled for your organization.
3. Clear the browser's cache and cookies for claude.ai.
4. Sign out of your Claude account, then sign in again.

**When the extension won't connect to Claude Desktop or Claude Code**

1. Begin with the extension itself: restart it or update it. This first step is the same whichever of the two products you are trying to reach.
2. For Claude Desktop, look at the app's Connector settings and find the Claude in Chrome toggle. If the toggle isn't active, restart or update Claude Desktop.
3. For Claude Code, restart or update Claude Code if the extension still fails to connect.

As an example, a developer on a Pro plan has signed in to the extension without trouble, but it won't link to Claude Code. The subscription, cookie and sign-out steps are meant for installation and sign-in failures, so the developer moves to the connection steps: update or restart the extension first, and then do the same for Claude Code if the connection is still missing.